# Choosing an access control in Claude Enterprise

The Claude Enterprise plan includes single sign-on (SSO), SCIM, audit logs, custom retention and dedicated support. SCIM stands for System for Cross-domain Identity Management, and it syncs users automatically from an identity provider. Beyond sign-in and provisioning, administrators have three further controls over how Claude is reached. Two concern the network and one concerns sessions.

| Goal | Control |
|---|---|
| Allow Claude to be reached only from approved IP ranges | IP allowlisting |
| Stop people on the company network from using unauthorized Claude organizations | Tenant Restrictions |
| Set timeout, re-authentication and session management policies | Session security settings |

**When the question is where a connection comes from,** use IP allowlisting. It is a network-level access control that restricts Claude to the IP ranges that have been approved.

**When the question is which organization a person reaches,** use Tenant Restrictions. They prevent users from accessing unauthorized Claude organizations from your network.

**When the question is how long a sign-in lasts,** neither network control is the one to look at. Session security settings hold the session timeout, the re-authentication policy and the session management policies.

The two network controls are easy to confuse. IP allowlisting is defined by approved address ranges, while Tenant Restrictions are defined by which Claude organizations are authorized. An administrator who finds employees using an unauthorized Claude organization from the office network needs Tenant Restrictions. One who wants Claude limited to known address ranges needs IP allowlisting.